**Q: I saw a "MEMORY PROTOCOL" block quoted in a colleague's notes. Where in my request do I paste it?**

Nowhere. The Claude API adds that block to the system prompt itself whenever the memory tool, which lets Claude keep files across conversations, appears in `tools`. The inserted text starts with "IMPORTANT: ALWAYS VIEW YOUR MEMORY DIRECTORY BEFORE DOING ANYTHING ELSE." and continues with the "MEMORY PROTOCOL". This Python SDK request gets the instruction without sending any of it:

```python
import anthropic

client = anthropic.Anthropic()

message = client.messages.create(
    model="claude-opus-5-6",
    max_tokens=2048,
    messages=[{"role": "user", "content": "Continue the migration plan."}],
    tools=[{"type": "memory_20250818", "name": "memory"}],
)
```

No beta header is required. Your application still needs a client-side handler that runs the memory commands and rejects paths outside `/memories`.